Arca Life Sciences, the Claude marketplace plugin titled Arca FDA, Trials & PubMed, has firm limits set out in its listing. It has no access to private documents, patient data or non-public FDA correspondence. Filing reports or submissions is also beyond what it can do. The listing describes what the plugin returns as "Research material, not medical advice."